Two founders of a digital agency have heard that a competitor's staff hold credentials for working with Claude. Their own agency has no formal relationship with Anthropic, and one of them asks whether their team can earn the same credentials.

Anthropic makes the role-based Claude certifications available to members of the Claude Partner Network. That covers all four: Claude Certified Associate: Foundations, Claude Certified Developer: Foundations, Claude Certified Architect: Foundations, and Claude Certified Architect: Professional. Since the agency is not a member, the step open to the founders is to apply, and Anthropic says that firms can apply to the Claude Partner Network. Members earn the certifications through proctored, identity-verified exams delivered by Pearson Professional Assessments, and preparation courses for them are available in the Anthropic Partner Academy.